### What to do with 429s and 529s

**Asker:** Building my first eval harness on the Claude API, and some calls come back with 429 or 529. What's the correct handling?

**Answer:** Treat them as transient: retry with backoff, add jitter (random variation in the wait), and cap the number of attempts. There are two ways to get this wrong. Skipping retries turns these errors into spurious failures, which can make one variant or one time of day look worse than it is. Retrying with zero delay is the worse mistake, because it multiplies cost invisibly and can escalate a single 429 into a torn-down batch. Jittered backoff with a cap on attempts avoids both.